OAuth Redirect URL and OAuth Allow Lists are two required fields for a Zoom General App, according to the Zoom plugin's Team Chat Environment Setup guide in Anthropic's knowledge-work-plugins repository. The redirect URL is the app's OAuth callback endpoint. The allow lists hold all URLs that Zoom should allow as valid OAuth redirects, each entered as a complete URL or a base URL. The guide's example callback for local development is:

```
http://YOUR_DEV_HOST:4000/auth/callback
```

For production it shows:

```
https://yourdomain.com/auth/callback
```